**`ccr_agent_proxy_credential_updated`**

`ccr_agent_proxy_credential_updated` is the Activity Feed event for a change to a Claude Tag Bundle credential's name, hosts, or `auth`. Its `updated_fields` list uses these names:

| Credential field | Name in `updated_fields` |
| --- | --- |
| `display_name` | `display_name` |
| `allowed_hosts` | `host_constraint` |
| `auth` | `auth` |

A change to `path_prefixes` alone doesn't record this event; it records only `ccr_agent_proxy_rule_updated`. The Claude Tag API is in beta and available to Claude Enterprise organizations only.